**Test plan: scope handling for a Linked billing back end in Python**

These tests protect an app that uses Linked billing, the beta Claude Platform OAuth feature that charges your product's Claude usage to each customer's own Claude organization. The app still has the deprecated `org:billing_attribution` scope. Both helpers are our own code, not SDK calls.

```python
DEPRECATED = "org:billing_attribution"

def scope_string(scopes):
    if DEPRECATED in scopes and (
        "billing:attribution" in scopes or "offline_access" in scopes
    ):
        raise ValueError("request the deprecated scope by itself")
    return " ".join(scopes)

def customer_token(approved_scopes, exchange):
    if set(approved_scopes) == {DEPRECATED}:
        return None
    return exchange["access_token"]
```

**Case 1: mixed scopes.** Pass the deprecated scope with `offline_access`, then with `billing:attribution`, and expect `ValueError` both times. A pushed authorization request, which tells `auth.claude.com` what the customer will approve, gets `invalid_scope` for either pairing.

**Case 2: deprecated scope alone.** Expect the string `org:billing_attribution`. Sending it unaccompanied is one of its two rules. The other can't be unit tested: once someone removes the scope on the app's **Permissions** tab in the Claude Console, it can't be added again.

**Case 3: misleading field.** Give `customer_token` a deprecated-only approval and a code exchange response that contains `access_token`. Expect `None`. Such a customer holds no token of their own, and the returned value must never be treated as theirs.

**Case 4: upgrade request.** Pass `["billing:attribution", "offline_access"]` and expect `billing:attribution offline_access`. A customer on the deprecated scope gets their own tokens by approving again with that string. Before a manual end-to-end run, confirm that both permissions are on and that the app has a default workspace, where requests with customers' own access tokens run.